To save a week of infrastructure work, the developer of a sports-commentary generator plans to skip creating cloud storage. He assumes he can leave the workspace on the storage Anthropic provides and still count it as having zero retention on Claude's most capable models.

That shortcut doesn't work on Claude Platform. The zero-retention option for those models is Enterprise Frontier Safeguards (EFS), in beta for eligible organizations, and EFS requires a bucket that the customer owns. When a workspace uses Anthropic-managed storage, Anthropic stores encrypted copies of its prompts and responses, so the workspace isn't on EFS.

His plan needs one more task: set up a bucket in the company's own cloud account, following the EFS setup guide for his platform. Sealed Safety Data, the encrypted prompts, responses and model reasoning, is then written to that bucket, and Anthropic doesn't retain the prompts and responses.